**Which events move a chat's last update time?**

Renaming a chat may leave its last update time untouched, so that timestamp is not a dependable way to notice every edit. Three events do move it: a new message arriving, the chat entering or leaving a project, and deletion of the chat in claude.ai. Any other edit comes with no such guarantee. In Anthropic's Compliance API, the Get chat messages endpoint returns this timestamp beside `chat_messages` as the chat-level field `updated_at`.